**Moving a participant's video in a Zoom immersive layout**

To shift a participant to a new spot or give the video a new size, a Zoom app takes two steps. It removes the current drawing using the participant's `participantUUID`, then draws that participant again with the new coordinates and dimensions. Every drawn element is changed this way, because the Zoom Layers API, as documented by the Zoom plugin in anthropics/knowledge-work-plugins, cannot update an element in place.

```javascript
// Move a participant
await zoomSdk.clearParticipant({ participantUUID: uuid });
await zoomSdk.drawParticipant({ participantUUID: uuid, x: 100, y: 200, width: 640, height: 480, zIndex: 1 });
```